A charge that appears in the middle of a billing period, right after a team grows or moves people to a higher seat type, can be explained by proration on the Claude Team plan. When an organization adds a member or upgrades a seat, Anthropic bills the prorated amount right away. A seat upgrade made on January 15, for example, is charged on January 15 for the days left in that cycle.